Remembering what a user prefers, what a project involves and what was said in earlier conversations requires somewhere to store those things and a way to revise them. Claude gains both when Mem0 is connected. Mem0's marketplace listing says Claude can store preferences, project context and conversation history, and then, as new information arrives, search those memories, update them or forget them.